Review and approval stay with the advisor when Claude writes up follow-ups, CRM updates and compliance checks for an advisory firm. CRM stands for customer relationship management, the system being updated. Claude's part is to produce the draft, and the advisor's part is to check it and approve it. This arrangement belongs to Anthropic's offering Claude for Financial Advisors.